**Q: If I list a Claude Haiku 5.5 agent under my Claude Opus coordinator (`claude-opus-5-6`) in Claude Managed Agents, does it inherit the coordinator's settings and get charged at the coordinator's price?**

No on both counts. In Managed Agents (beta), an entry in the roster, the `predefined_agents` list under `subagents` in the `multiagent` block, is only a reference to another agent. The worker keeps the `model`, `system` and `tools` from its own definition.

Billing follows the worker's model too. A worker created on `claude-haiku-5-5` has its tokens billed at Claude Haiku 5.5 rates, even though a `claude-opus-5-6` coordinator gave it the task. Any tool the worker needs therefore belongs in the worker's own `tools`.